Claude Managed Agents is a beta feature, and the beta header that goes with it is `managed-agents-2026-04-01`. Developers can reach it through the Claude API, Amazon Bedrock, Claude Platform on AWS, and Claude Models on Google Cloud (Anthropic managed). The status is the same on each of those four platforms: every one of them lists Managed Agents as beta.